**I'm new to the Plugins API in our Claude Enterprise organization. In `DELETE /v1/organizations/plugins/{plugin_id}/installation_settings/{target}`, what am I supposed to put in the two placeholders? Is `target` my organization's ID?**

No, `target` never takes an organization ID. The Remove Plugin Installation Setting endpoint accepts two kinds of value there. The literal word `organization` selects the Plugin's organization-wide setting. An RBAC Group's ID, which starts with `rbac_group_`, selects that group's own setting.

The other placeholder, `plugin_id`, is the ID of the Plugin and starts with `plugin_`. A path that removes the organization-wide setting therefore looks like this:

```
/v1/organizations/plugins/plugin_01JyHfbRkZvD1gW7oTqXc3Ne/installation_settings/organization
```

Both path parameters are strings. To clear one group's setting instead, replace the final segment with that group's `rbac_group_` ID.